`CLAUDE_CODE_DISABLE_NONESSENTIAL_TRAFFIC`, `DISABLE_ERROR_REPORTING`, `DISABLE_TELEMETRY` and `DO_NOT_TRACK` are four privacy toggles whose need for approval Claude Code judges by value, not by name, when they come through server-managed settings (Claude for Teams and Claude for Enterprise). A truthy value such as `1` or `true` can only turn tracking, reporting or other nonessential traffic off, so it applies without asking. Any other non-empty value brings up the security approval dialog in sessions where Claude Code asks for approval. This block applies with no prompt:

```json
{
  "env": {
    "DISABLE_TELEMETRY": "1",
    "DO_NOT_TRACK": "true"
  }
}
```